A GitHub event can still start a run of a developer's Claude Code cloud scheduled task even while that developer is shut out of Claude Code. Runs on a schedule continue too, and neither kind has a time limit. Meanwhile the developer, signed in with a Claude account from an unlisted address, sees a 403 API error reading `Your IP address isn't in this organization's allowed range.` This mix of blocked access and continuing runs comes from the Claude Enterprise IP allowlist (beta).